Claude can revise a diagram, chart, or interactive visual that it built earlier in a conversation. The user may ask follow-up questions about the visual and have Claude adjust it as the exchange goes on, for example by asking what one part of a diagram means and then requesting a change to it. These visuals are made with HTML and SVG and are in beta on Claude web and desktop.